# Worked example: reading an Acknowledge Work response

A developer is inspecting what the beta Claude API returns from Acknowledge Work, the call that confirms receipt of a work item in a self-hosted environment. The response is a `BetaSelfHostedWork` object. An excerpt with shortened identifiers looks like this:

```json
{
  "type": "work",
  "id": "work_...",
  "environment_id": "env_...",
  "data": {
    "type": "session",
    "id": "session_..."
  },
  "metadata": {
    "foo": "string"
  }
}
```

*What kind of object is it?* The `type` is `"work"`, the only value this field ever has. The top-level `id` identifies the work item, and `environment_id` says which environment it belongs to.

*What has to be done?* The answer is in `data`, a `BetaSessionWorkData` object. Its `type` is `"session"`, and its `id` is the identifier of the session.

*What did the user attach?* `metadata` is a map of user-provided key-value pairs with string values.

*When did things happen?* The full object carries six RFC 3339 timestamps:

| Field | Records | Nullable |
|---|---|---|
| `created_at` | Work was created | No |
| `acknowledged_at` | Item was acknowledged and assigned to a self-hosted sandbox | Yes |
| `started_at` | Execution started | Yes |
| `latest_heartbeat_at` | Most recent heartbeat | Yes |
| `stop_requested_at` | Stop was requested | Yes |
| `stopped_at` | Execution stopped | Yes |

Subtracting `created_at` from `acknowledged_at` gives the developer the interval between creation and assignment to a sandbox, provided `acknowledged_at` is not null.